An auditor of a retailer's analytics setup already knows the tables in a BigQuery dataset, but she also wants an inventory of its custom functions, its trained models and any rules that limit which rows people can see. The BigQuery REST API reference in the bigquery-api skill of the bigquery plugin (anthropics/claude-tag-plugins) gives three families of endpoints.

Routines, meaning UDFs (user-defined functions) and stored procedures, live at `/projects/{p}/datasets/{d}/routines`, which takes `GET` and `POST`; a single routine at `/routines/{r}` takes `GET`, `PUT` and `DELETE`. BQML models are listed with `GET /projects/{p}/datasets/{d}/models`, and one model at `/models/{m}` takes `GET`, `PATCH` and `DELETE`. Row-level security policies are returned per table by `GET /projects/{p}/datasets/{d}/tables/{t}/rowAccessPolicies`. For her inventory, the `GET` calls are enough.